On the Claude API, the Messages API and Managed Agents share one model list for adaptive thinking, the mode where Claude chooses per request whether to think. The list covers Claude Fable 5.2, 5.1 and 5; Claude Mythos 5.2, 5.1, 5 and Claude Mythos Preview; Claude Opus 5.6, 5.5, 5, 4.8, 4.7 and 4.6; Claude Sonnet 5.6, 5.5, 5 and 4.6; and Claude Haiku 5.5.